The `xlsx` skill in Anthropic's claude-agent-sdk-demos Excel demo includes one background color among its color coding standards for financial models. A yellow background, RGB 255,255,0, marks key assumptions that need attention or cells that need to be updated. Like the skill's text color conventions, it is a default: it holds unless the user or an existing template says otherwise.